**Getting Claude's pull request reviews on every repository in a GitHub organization**

A team that wants all of its repositories reviewed, future ones included, doesn't have to add them one by one. Claude Code Review can cover an eligible github.com organization as a whole, reaching each repository there that the Claude GitHub App has access to. Expect that spend may rise significantly, and note that a monthly spend limit and GitHub owner access are prerequisites. The control is **Review runs** on the organization's own row of the **Repositories** table, under **Organization settings > Claude Ship** on claude.ai: click **Edit**, pick an option, then confirm.